`channelsEnabled` matters to Anthropic Console accounts that authenticate to Claude Code with an API key once their organization deploys managed settings. Without managed settings, these accounts are allowed channels, which let plugins push messages into sessions, by default. After managed settings are deployed, Claude Code blocks channels on those accounts as well, and the block stays until the key is `true` in managed settings:

```json
{
  "channelsEnabled": true
}
```